Total spend across many runs of one agent cannot be capped at the agent or deployment level in Claude Managed Agents, because spend caps work per session. If a scheduled deployment fires ten times, each of the ten runs is capped on its own and nothing adds them up against a deployment-wide ceiling. The broader controls are the organization and workspace spend limits in the Console, which remain in force. The per-session control is the `budget`, a hard limit on a single session's list cost.